`litigation-legal`, the Litigation Counsel Plugin in Anthropic's anthropics/claude-for-legal repository, has three safeguards according to its README. It tags citations by source, so the user knows which ones came from a research tool and which ones need checking. It applies privilege markers conservatively, so that nothing is waived by accident. It also gates consequential actions, namely filing, sending and executing, behind explicit confirmation.